**One blocked command no longer halts the whole job**

Fatima, a backend developer, leaves Claude Code working through a list of chores in auto mode while she attends meetings. She used to return to find it paused on a single refused action, with several unrelated chores untouched.

Claude Code 2.1.268 (September 10, 2026) improved auto mode denials, the cases where a rule blocks an action Claude attempts. The message Claude receives after a denial began naming the rule that blocked the action. It also asks Claude to try a safer method and to finish unrelated work before stopping to ask the user.

The change was to the message sent to Claude; the action itself is still denied. For Fatima, that means Claude is told which rule applied and is asked to complete the other chores before coming to her. She can confirm her version with `claude --version`.